A completed `product-legal` configuration left at the old location `~/.claude/plugins/cache/claude-for-legal/product-legal/*/CLAUDE.md` gets carried forward rather than rebuilt. The copy happens when that file is populated (free of `[PLACEHOLDER]` markers) and nothing is yet at `~/.claude/plugins/config/claude-for-legal/product-legal/CLAUDE.md`. Claude is instructed to copy it over and then let the user see what moved. This is the migration step of the `cold-start-interview` skill in Anthropic's anthropics/claude-for-legal repository.